The `evaluation` object on a Claude Managed Agents tool-use event explains how the permission outcome was reached. Most such events carry it. Its `type` names the policy that produced the outcome: `always_allow`, `always_ask` or `auto`. When the type is `auto`, the policy under which the server evaluates each call, the object adds the server's determination as a nested `evaluated_permission` object. For `ask` and `deny` outcomes, that nested object includes a `reason_code`:

```json
{
  "type": "auto",
  "evaluated_permission": { "type": "deny", "reason_code": "high_risk" }
}
```